**Keeping Code sessions from reading outside the project**

*We run Claude for Government. When someone uses Code in Claude Desktop, can I stop Claude from opening files beyond the project they picked?*

Turn on **Block reads outside workspace folders**. It prevents Claude's file tools in Code sessions in Claude Desktop from reading anything outside the session's project folder and the folders you've listed in **Allowed workspace folders**, the setting that controls which folders members can pick as a project. It's off by default and needs Claude Desktop 1.46388.1 or later; older versions ignore it.

Don't assume that it confines shell commands the same way on every machine. The block described above is for file tools, and how the setting affects the shell commands Claude runs differs by operating system.